The MCP (Model Context Protocol) prompt workflow in a client has four steps. First, the user selects a prompt, such as "format". Second, the system asks for the required arguments, such as which document to format. Third, the prompt is sent to Claude with those values interpolated into it. Fourth, Claude can use tools to fetch additional data and complete the task.